**Q: Is defining tools mid-conversation limited to my own custom tools, or do Anthropic's tools work too?**

Both work, with two exclusions. Under the Claude Messages API's `inline-tools-2026-09-15` beta header, a `tool_addition` block in a `role: "system"` message can hold a `tool_definition` object. Its `definition` is a `tools` entry, such as a custom tool or an Anthropic-defined client or server tool. The usual configuration comes along, including `cache_control` and `defer_loading`.

The exclusions are the computer use and browser use tools. During the beta, defining either one in a message returns a 400 error that says so. Declare them in `tools` instead and add them by reference, setting the block's `tool` field to `{"type": "tool_reference", "name": "..."}`.